Someone who needs to complete a W-9, an I-9, a USCIS form like the I-130 or the N-400, or the DS-11 application for a U.S. passport can do that work with Claude through a plugin on the Claude marketplace. The plugin is called Basic Docs, and filling out government forms is the first purpose its listing gives. The listing also cautions that the plugin offers no legal advice and does not submit anything.